A sociology lecturer preparing a seminar has a question in mind, whether remote work changes how often people see their neighbours, but she does not know which keywords researchers use for it.

With the SciSpace plugin for Claude, she can enter either a topic or the research question itself. SciSpace uses question-aware semantic search, meaning a search by meaning that takes the question into account, and it returns relevant studies.

Each result has six pieces of information: title, authors, year, citation count, abstract and a link to the original paper. The results are shown in an interactive table in Claude. The lecturer can read the abstracts, note the years and citation counts, and follow the links for the papers she may assign.